# Runbook: picking an AWS fallback for workloads that compact in the background

**Purpose.** Three workloads run on the Claude API and rely on background compaction, the beta Messages API feature that produces a conversation summary while the conversation proceeds. This runbook identifies which AWS platform can take each one over without a change of model.

**Step 1: match the model to a platform.**

| Workload model | Amazon Bedrock | Amazon Bedrock (bedrock-runtime) | Claude Platform on AWS |
| --- | --- | --- | --- |
| Claude Fable 5.2 | Not listed | Listed | Listed |
| Claude Mythos 5.2 | Not listed | Listed | Not listed |
| Claude Mythos 5 | Listed | Not listed | Not listed |

Claude Opus 5.6, Opus 4.6 and Sonnet 4.6 follow the Fable 5.2 row. Claude Mythos 5.1 is listed on both Bedrock platforms, and Claude Platform on AWS lists no Mythos model.

**Step 2: note the consequence.** No single AWS platform covers all three workloads. Fable 5.2 and Mythos 5.2 can share bedrock-runtime, but Mythos 5 needs Amazon Bedrock.

**Step 3: carry the beta over.** Every route requires `compact-2026-09-04`, and only that beta. For bedrock-runtime, call the InvokeModel API and place the beta in the request body.

**Step 4: consider a fallback outside AWS.** If one platform must hold everything, Claude Models on Google Cloud (Google managed) and Microsoft Foundry (hosted on Anthropic) both list Mythos 5.2, Mythos 5.1 and Mythos 5, together with Fable 5.2, Opus 5.6, Opus 4.6 and Sonnet 4.6. Microsoft Foundry (hosted on Azure) lists none of those seven models for background compaction, so it cannot serve as the fallback here.